`unwrap()` is the SDK helper that verifies the signature of a Claude Managed Agents (beta) webhook delivery and parses the event in the same call. It exists in every SDK except C#, and is named `Unwrap()` in Go and `verify()` in Rust. The helper reports an error when the signature is invalid or when the payload is more than 5 minutes old. Each delivery includes three headers: `webhook-id`, `webhook-timestamp`, and `webhook-signature`.